The `content_scan` object on a plugin reports the scan result for its served version (the version members get) through `status`, `assessment` and `reason`. Right after `POST /v1/organizations/plugins` creates a plugin in a Claude Enterprise organization that has content scanning on, the Plugins API response holds no verdict:

```json
"content_scan": { "status": "processing", "assessment": null, "reason": null }
```

The scan is still running at that point, which is why `assessment` and `reason` are `null`. Its result arrives asynchronously, after the create call has already returned.